**Handing a refused turn to a different model**

A refusal does not have to be the end of a turn on Claude Platform. If the request uses Resumable Messages (beta, header `resumption-2026-10-08`), the feature that resumes unfinished turns, a second model can take over the refused turn. The mechanism is called fallback. An application with no usable resumption token may instead ask Claude to continue in a new `user` message. In that case it should not run the turn's tool calls after the refusal, and it answers each `tool_use` block, apart from skipped calls, with an error `tool_result` at the start of that message.